`permissions.blockWritesOutsideWorkingDirectories` in Claude Code (v2.1.314 or later) can be checked with a single request. After enabling it, ask Claude to create a file with the Write tool somewhere outside your working directories. The path `~/block-test.txt` works, provided your home directory isn't itself a working directory. With the block in effect, Claude Code refuses the call and reports that the setting blocks writes outside the working directories.